Members of a Claude Team or Enterprise organization can use skills only when two organization-level settings are on. Defaults vary: a Team plan comes with the feature already enabled, an Enterprise owner has to confirm both settings, and an organization with HIPAA readiness or another regulated configuration starts with skills off until an admin turns them on. The two settings are named Skills and Cloud code execution and file creation, and they sit on the "Policy" tab under Organization settings > Plugins & skills.